A senior engineer is tired of spending afternoons interviewing candidates who passed the homework round and then fail in conversation. He suspects AI-written submissions and asks whether any company has fixed this.

Deel, a customer of the recruiting company micro1, faced that situation. According to Anthropic's micro1 case study, 85% of Deel's candidates used AI for take-home tests. micro1's AI interviewer, part of a platform that uses Claude to evaluate technical skills through dynamic conversations, increased Deel's human interview pass rates from 10% to 50%. In other words, half of the candidates who reached a human interviewer passed, where one in ten had passed before. The case study said this improvement helped Deel reduce recruitment costs by over 80% while improving candidate quality.